The request lifecycle of the Anthropic API has five phases, and every interaction between an application and Claude follows them in order. First, the web or mobile app sends a request to your server. Second, your server sends a request to the Anthropic API. Third comes model processing, in which Claude generates text. Fourth, the API sends a response to your server. Fifth, your server sends a response to the client, where the text appears in the user interface.